**Q: If I tell the inventory planner when my busy season ends, how does that change the order size?**

The inventory-planner skill in Anthropic's Small Business plugin caps the order at the days left in the season once the owner names an end date:

```
days_left       = season_end_date − expected_arrival_date
target_uncapped = (60 + lead_time_days) × sizing_velocity
target_capped   = days_left × sizing_velocity
```

The cap is never silent. Claude is told to show both numbers and say which one is being ordered. In the skill's example, an AC season ends 47 days after the order lands; at 7.0/day with 20 on hand, that means 309 units, or 8 cases for USD 1,184, against an uncapped 11 cases for USD 1,628.